A community radio station rewrote the agent that assembles its weekend playlist notes and archived the first version. Saturday came with no notes. The producer looks for a way to switch the recurring job back on and finds that its state is archived.

The recurring job is a scheduled deployment, which starts sessions on a schedule in self-hosted Claude Managed Agents. The server archives a scheduled deployment when the agent behind it is archived, so retiring the first agent took the schedule with it.

The fix for this state is a replacement. The developer creates another scheduled deployment and gives it an active agent, here the rewritten one. This differs from a paused scheduled deployment, whose creator fixes the error and unpauses it.